`src/index.ts` is the Worker in the claude-quickstarts Cloudflare Worker self-hosted sandbox demo, the code that receives webhook deliveries. It accepts POST requests only, caps the body at 1 MiB and checks the signature. After that it polls and acks work items until the queue is empty, handling 25 items at most. Any work item whose environment or ID shape is wrong is skipped.